How should stored credentials be divided among the users of an application built on Claude Managed Agents (beta)? The platform leaves the choice to your application's model. Each tenant or user can have a separate store, or everyone can draw on one shared store. Either way, the unit you create is a vault, made with `client.beta.vaults.create(...)` and named in `vault_ids: ["vlt_..."]` at session creation.